An interrupted Claude Managed Agents (beta) session may go quiet when one of its workflow runs finishes, because after a `user.interrupt` the agent might not take its turn on the run's ending notice. The client has two options: send the agent a `user.message`, or look at the run's `result` directly. The end of the run is still reported, through the `workflow_run.status_ended` event.